The `call-list` skill, which builds a daily call list in Anthropic's Small Business plugin, has four listed trigger phrases: "call list," "who am I calling today," "top five to call today," and "block time for calls." It is not the route for every request about leads. When an owner wants leads scored or ranked but has no need for calendar blocks, the request goes straight to `lead-triage`, the plugin's lead-scoring skill.